Two people running a math tutoring service disagree. One wants Claude to judge for itself how much reasoning a problem needs. The other wants to set the amount of thinking herself. Both need to know whether a given model accepts their approach.

The Claude Models API's `ThinkingTypes` object has a key for each. The `adaptive` key says whether the model accepts thinking with type 'adaptive', in which the model decides whether and how much to think. The `enabled` key says whether the model accepts thinking with type 'enabled', which is extended thinking with a `budget_tokens` value set by the caller.

Each key is a `CapabilitySupport` object with a `supported` boolean. The first tutor checks `adaptive`, the second checks `enabled`, and neither result tells them the other, because each key is read on its own.